Lena writes the instructions that her company's AWS-hosted app sends to Claude for summarizing product reviews. Her method is trial and error: change a sentence, run it on two or three reviews, and keep whatever looks better. Last week a tweak that fixed one case seemed to break others, and she had no way to be sure.

The "Prompt engineering" module of the Claude Academy course "Claude with Amazon Bedrock" addresses this habit. Its 6 lessons aim to teach writing prompts that actually work, with a focus on three areas: prompting strategies, evaluation frameworks, and systematic testing approaches. The first relates to how Lena words her instructions, and the other two to checking her changes methodically. By the end of the course, she should be able to build and evaluate prompts using structured approaches.